**`result["content"]`: accepted forms for browser results**

`result["content"]` in a Python client for the Claude API's browser use tool (`browser_toolset_20260801`) takes either a plain string or a list of content blocks. Results of navigation and tab-management members should include a `browser_state` block, which calls for the list form:

```python
result["content"] = [
    {"type": "text", "text": "Navigated to https://example.com/docs"},
    {
        "type": "browser_state",
        "tabs": [
            {
                "tab_id": "tab-1",
                "title": "Documentation",
                "url": "https://example.com/docs",
                "active": True,
            }
        ],
    },
]
```